Choosing the strongest wording from several rounds of trigger testing changes nothing until that wording sits where agents look for it. At startup, agents load only the name and description of each Agent Skill, so the selected text has to be written into the skill's own file. Applying an optimized description therefore begins with editing the `description` field in the frontmatter of `SKILL.md`. The version to write there is the iteration that passed the largest share of held-out validation queries, which may be an earlier draft than the last one produced.